**How to configure the Node.js orchestrator from the Zoom plugin's REST + webhooks guide**

The guide "Automatic Skill Chaining: REST API + Webhooks", part of the Zoom plugin for Claude, contains a small Express orchestrator that creates meetings through `POST /api/meetings` and receives Zoom events at `POST /webhooks/zoom`. It lists six environment variables for that server.

1. Set the credentials. `ZOOM_ACCOUNT_ID`, `ZOOM_CLIENT_ID` and `ZOOM_CLIENT_SECRET` are used to request an access token with the `account_credentials` grant type.

2. Name the host. `ZOOM_HOST_USER_ID` is required for S2S (server-to-server) meeting creation, and the guide warns against relying on `me` to identify the host user. The orchestrator places the value in the request path:

```js
const z = await fetch(`https://api.zoom.us/v2/users/${encodeURIComponent(hostUserId)}/meetings`, {
  method: 'POST',
  headers: {
    Authorization: `Bearer ${token}`,
    'Content-Type': 'application/json',
  },
  body: JSON.stringify(body),
});
```

3. Provide `ZOOM_WEBHOOK_SECRET`. The server uses it to verify the `x-zm-signature` header on incoming events and to answer the `endpoint.url_validation` event.

4. Choose a `PORT`. When it is unset, the server listens on 3001:

```js
app.listen(process.env.PORT || 3001, () => {
  console.log('orchestrator listening');
});
```

5. Check the order of operations in the webhook handler. The guide's ingestion rule is that the endpoint always returns `200` after a durable enqueue or local persistence of the event. The example keeps its meeting state in an in-memory `Map` called `meetingStore`, while the guide's reference architecture places a queue between webhook ingress and the event processors.